Reproducing last week's run after the prompt has since been edited is possible in Claude Managed Agents, provided that the edit was made to the existing agent. Each update that changes an agent yields a new version, and a session can name the exact one it wants with `{type: "agent", id, version}`. The call that makes such updates is:

```
POST /v1/agents/{id}
```

It replaces the habit of creating another agent whenever the config changes. Agents managed through `ant apply` are changed by editing their file and re-running that command instead, since outside updates cause its next run to refuse.